**Troubleshooting a hand-written computer use executor (Claude API, Python)**

These entries apply to applications that run `computer_toolset_20260801` calls themselves. Each call is a `tool_use` block naming a member action, and `tool_input` below stands for the block's `input` dictionary.

**A `left_click` call raises `KeyError` on `coordinate`.** The handler assumes that a position is always sent. That field is optional. When it is absent, click at the cursor's current position. Replace `tool_input["coordinate"]` with `tool_input.get("coordinate")` and treat `None` as the no-position case.

**The `screenshot` handler returns a string.** A successful capture is answered with an image block inside a list, so the result's content looks like this:

```python
[{"type": "image", "source": {"type": "base64", "media_type": "image/png", "data": png_base64}}]
```

Here `png_base64` is the captured screen, encoded as a base64 PNG.

**Capture itself fails.** Check that there is a display to capture. The environment is a virtual display that you created, typically with Xvfb (X Virtual Framebuffer) or something similar, or an existing display that you connected to. Tell Claude about the failure in a `user` message:

```json
{
  "role": "user",
  "content": [
    {
      "type": "tool_result",
      "tool_use_id": "toolu_01A09q90qw90lq917835lq9",
      "toolset_name": "computer",
      "content": "Error: Failed to capture screenshot. Display may be locked or unavailable.",
      "is_error": true
    }
  ]
}
```

**There is no error format for other failures.** One shape covers them. Coordinates beyond the display bounds and actions that fail to run are also reported as a `tool_result` with `"toolset_name": "computer"` and `is_error: true`. Only the message changes, and it should be short and say what went wrong.